**Q: Claude's working on my task with my personal connectors, and teammates keep commenting in the thread. Who does it listen to, and how do I halt it?**

When Claude Tag uses a user's personal connectors in a Slack channel, Claude is designed to take direction from the connector's owner, which here is you. What other people post in the thread is treated as information for the task rather than as instructions. A teammate's comment can therefore inform the work, but Claude isn't meant to follow it as an order for what to do with your connectors.

To halt the work, tell Claude to stop in the task's thread. The connector's owner can do that there.